**Q: Some of Zoom's Contact Center scopes end in `:master` instead of `:admin`. I've never seen that suffix. What are those for?**

Among Zoom's classic Contact Center OAuth scopes, these `:master` scopes view a sub account's data. The scope `contact_center_sms:master` views a sub account's SMS log information and is associated with List SMS logs. The scope `contact_center_voice_call:master` views a sub account's voice call information and is associated with List voice call logs.

List SMS logs is not exclusive to the master scope. The same API also appears under `contact_center_sms:read:admin`, whose description is "View all contact center SMS log information". All three scopes are listed in `classic-scopes.md`, a reference file in the OAuth skill of the Zoom plugin for Claude.